**Picking up a paused run once the answer is in**

Hana's release tool runs Claude Code with `claude -p`. A run stopped at a question for the release manager, and Hana needs Claude to carry on from that point once he has chosen.

The run paused because her `PreToolUse` hook returned `"defer"`, which leaves the tool call pending. Her tool reads `deferred_tool_use` from the result, shows the question in its own UI, and waits. With the answer stored, it resumes the session:

```text
claude -p --resume <session-id>
```

The resume must use the same permission host as the first run, for example the MCP tool passed with `--permission-prompt-tool`. The same tool call fires `PreToolUse` again. This time the hook returns `permissionDecision: "allow"` with the answer in `updatedInput`, so the tool executes and Claude continues. For `AskUserQuestion`, `updatedInput` carries the original questions plus an `answers` object.